Before a support reply goes out, its claims can be compared with the customer's real plan and history to confirm that they match. In Anthropic's agent-sdk-workshop repository, the customer-support breakout suggests trying this check as an experiment by giving it to a separate helper agent alongside the main support agent. The helper to add for that pre-send fact check is the `verifier` sub-agent.